Five notification steps follow the early end of a clinical study. The ClinicalTrials.gov record changes to "Terminated" and states why. All sites and their investigators are informed. Enrolled participants each get an explanatory letter. The institutional review board hears at once, along with the reason for stopping. For studies on the IND pathway (drugs) or the IDE pathway (devices), FDA is notified inside the regulatory deadline. Anthropic's clinical-trial-protocol skill, in the anthropics/healthcare GitHub repository, calls for these steps under Section 10.2, Study Discontinuation and Closure.